**Can Cowork prepare debrief briefs automatically each morning?**

Yes, with a scheduled task. In Claude Cowork, type `/schedule` in the prompt or open **Scheduled** in the Cowork sidebar. For example:

```
/schedule Weekdays at 9am. Check the hiring folder for candidates with all scorecards in, run /recruiting-pipeline on each, and write the brief to Hiring/<role>/debrief.
```

Each weekday morning, Cowork checks the hiring folder for candidates whose scorecards have all been submitted. It runs `/recruiting-pipeline`, the recruiting skill from the Human Resources plugin that you can customize, on each of them and writes the brief to that role's debrief folder. The brief is then waiting before the debrief meeting starts.